**Writing a small URL builder for Claude Models on Google Cloud (Anthropic managed). Which paths should skip the workspace part, and what goes there?**

Your builder needs a second base URL for three path prefixes: `/v1/organizations/` (organization-level routes), `/v1/user_profiles` (user profile routes), and `/v1/compliance/`. None of these takes a workspace ID. For them, the literal segment `claudeOrganization` replaces `workspaces/{workspace}`:

```text
https://claude.googleapis.com/v1/projects/{project}/locations/global/claudeOrganization/invoke
```

Append the Claude API path to that base just as you would to the workspace form, so the user profile routes start at `.../claudeOrganization/invoke/v1/user_profiles`. The project ID and the `global` location stay in both forms. Calls such as the Messages API keep using the workspace version, `.../locations/global/workspaces/{workspace}/invoke`.